The tool names `get_report`, `get_connection_status`, `ga4_link_google_ads`, `fetch` and `account_snapshot` all appear in a single tool list in the Claude marketplace. None of the five is a platform name followed by create, edit or read, which is the shape of neighboring entries such as `apple_ads_read` and `chatgpt_ads_edit`. The list belongs to Opus Growth, a plugin for managing advertising accounts through chat.